A serial number supplied on a second turn and a serial number that does not exist had no eval task when Anthropic's single-agent-loop-kit support-desk example scored its as-tool change on 2026-10-09. That change calls the `diagnostics` subagent as a tool. The main eval, `evals/golden.jsonl`, was agreed as it stood, and tasks for those cases were deliberately left out. They were still missing once the change was kept. The run's plan refers to them as the two diagnostics gap tasks.